A Claude Console role, an organization-level grant and AWS permissions all have to be ready before one particular setup can start on Claude Platform on AWS. The role is Admin, the permissions are IAM permissions for your IAM principal, and the grant is your organization's access to the feature being configured: Enterprise Frontier Safeguards (EFS), which is in beta.